**I just use Claude.ai in the browser and have never tried Skills. Where do I begin?**

Anthropic's March 5, 2026 guide "Skills explained" gives Claude.ai users three starting steps. First, enable Skills in Settings → Features. Next, create your first project at claude.ai/projects. Then try combining project knowledge with Skills on your next analysis task. Skills are folders of instructions, scripts and resources that Claude loads when they are relevant to a task, while a Project holds background documents and context that stay loaded within it. The third step therefore pairs reference material with procedural knowledge in one piece of work.